**PopHIVE Public Health Data: An Overview**

PopHIVE Public Health Data is a plugin listed in the Claude marketplace. Its purpose is to give access to public health data drawn from PopHIVE dashboards, and its listing describes that data as near real-time. Six subject areas are named in the listing's summary: immunizations, respiratory diseases, chronic conditions, hospital capacity, injury/overdose rates and youth mental health trends.

The datasets come from Yale School of Public Health. According to the listing, the plugin "provides comprehensive access to PopHIVE's public health datasets" from that school. The word "comprehensive" is the listing's own characterization of the plugin's reach.

Immunization is one area where the listing is specific about where the numbers originate. The plugin includes childhood immunization data from two named sources, CDC NIS and Epic Cosmos. A reader who wants to know which data stands behind the plugin's childhood immunization coverage therefore has two names to remember.

The listing also says who the plugin is meant for. It calls PopHIVE Public Health Data "perfect for epidemiologists, public health researchers, policy makers, and anyone analyzing population health trends." The first three groups are professional roles, while the last is defined by the task at hand, so the intended audience extends beyond people who work in public health by title.